In the logs of a museum's history guide chatbot, a pattern stands out: each time a backup model writes an answer, the visitor's following question fails with a 404.

The guide combines server-side `fallbacks` on the Claude API with message threads, a Messages API beta (header `message-threads-2026-08-12` on every request) that stores a conversation so that later requests send only new messages. A thread keeps one model. A response written by a fallback model, recognizable by a `fallback_message` entry in `usage.iterations`, is therefore not stored and can't be continued.

Check `usage.iterations` after each response. When that entry is present, send the full conversation from the app's own copy, including that response and the visitor's next message, with `system`, `tools` and `"thread": {"type": "create"}`. Keep the server-side fallback beta header on that request. The SDK's thread helper performs these steps itself.